Omar has just finished a set of instructions that tell Claude how to write up assay results, but his next experiment won't produce numbers for two weeks and he wants to try the instructions today. He doesn't need to wait. His instructions are a skill (written instructions that Claude opens when a job matches it), and a skill can be tested either on something of your own or on a made-up example. With nothing to share, Omar starts a new chat and sends this prompt, filling in his skill's name:

```
Make up a realistic input for my [name of your skill] skill and show it to me. Then use the skill on it.
```

Claude shows him the invented input first, so he can compare the write-up against what went in.